**Reference card: `option.WithFederationTokenProvider` with go-spiffe**

The Anthropic Go SDK (`github.com/anthropics/anthropic-sdk-go/v2`) can authenticate to the Claude API with a JWT-SVID, the signed token that proves a workload's SPIFFE identity. A token provider is a function that the SDK calls before each token exchange, which removes the need for spiffe-helper.

**Argument 1: the provider.** Its signature is `func(ctx context.Context) (string, error)`. With go-spiffe v2 (`workloadapi` and `svid/jwtsvid` packages), it looks like this:

```go
const audience = "https://api.anthropic.com"

ctx := context.Background()
source, err := workloadapi.NewJWTSource(ctx)
if err != nil {
	panic(err)
}
defer source.Close()

fetchJWTSVID := func(ctx context.Context) (string, error) {
	svid, err := source.FetchJWTSVID(ctx, jwtsvid.Params{Audience: audience})
	if err != nil {
		return "", err
	}
	return svid.Marshal(), nil
}
```

**Argument 2: `option.FederationOptions`.** The type lives in `github.com/anthropics/anthropic-sdk-go/v2/option`, and the SPIFFE sample populates four of its fields:

| Field | Environment variable |
|---|---|
| `FederationRuleID` | `ANTHROPIC_FEDERATION_RULE_ID` |
| `OrganizationID` | `ANTHROPIC_ORGANIZATION_ID` |
| `ServiceAccountID` | `ANTHROPIC_SERVICE_ACCOUNT_ID` |
| `WorkspaceID` | `ANTHROPIC_WORKSPACE_ID` |

**Assembly.**

```go
client := anthropic.NewClient(
	option.WithFederationTokenProvider(fetchJWTSVID, option.FederationOptions{
		FederationRuleID: os.Getenv("ANTHROPIC_FEDERATION_RULE_ID"),
		OrganizationID:   os.Getenv("ANTHROPIC_ORGANIZATION_ID"),
		ServiceAccountID: os.Getenv("ANTHROPIC_SERVICE_ACCOUNT_ID"),
		WorkspaceID:      os.Getenv("ANTHROPIC_WORKSPACE_ID"),
	}),
)
```

**The link to the federation rule.** The `audience` constant has a counterpart on Anthropic's side. The federation rule whose `fdrl_...` ID fills `FederationRuleID` should always carry an `audience` matcher, and its value must be the one passed in `jwtsvid.Params`. With both set to `https://api.anthropic.com`, SVIDs issued for other relying parties are turned away. A workload that uses spiffe-helper follows the same principle, configuring the helper to request the rule's audience.